The design notes in cma-primitives.md, written for the launch-your-agent Claude Code skill, describe the happy path for Claude Managed Agents as short:

```
agent → environment → session → user.define_outcome
```

An agent is the versioned configuration, an environment is where sessions run, a session is one running instance, and `user.define_outcome` is the event that sets an Outcome, a self-grading stop condition. The notes add that a technical founder can run curl, the `ant` CLI or the SDK directly, so the skill should "expose it, don't hide it."